Oversight entities can review clinical trial protocols more easily when the protocols share a common structure and organization. Investigators, for their part, get help in examining the scientific basis of their assumptions, reducing uncertainty about how outcomes are interpreted, and avoiding lost data. These benefits are claimed by the preface of the clinical trial protocol template that Anthropic's anthropics/healthcare repository includes in its clinical-trial-protocol skill.